**Question:** Eval harness, Claude API, occasional 429s. Any retry beats no retry, so fastest is best?

**Answer:** No. A loop that retries with zero delay is worse than not retrying at all. It multiplies cost invisibly, and it can turn a single 429 into a torn-down batch.

The policy for transient errors such as 429 and 529 has two parts. Back off with jitter, which means waiting between attempts and randomizing the wait. Then cap the number of attempts so that the loop ends. Skipping retries altogether has its own cost, since unretried errors appear as spurious failures. Record the attempt count on each result row as well, so the retries stay visible in your data.